**Q: I want to point Claude Code at a stranger's repo. With the Bash sandbox on, nothing bad can happen, can it?**

It can. Anyone who can choose the commands Claude runs can get around Claude Code's sandboxed Bash tool, and a malicious repository is one way for someone to do that.

Two risks remain with every isolation approach, including the sandbox runtime, containers, virtual machines, and cloud sessions. If the session can reach the network, it can leak data that Claude can read. If the session can write to your project directory, it can change the code there. When choosing an approach, look at what the session can read, whether it has network access, and whether it can write to the project.